**Why an older Claude Desktop dropped built-in tool names from a policy**

A configuration error about an unknown built-in tool name, on a Claude Desktop release before v3.1623.0, meant that the app had dropped that name from the policy. When no name remained, the app asked before every tool that it recognized. Version 3.1623.0, released on 2026-10-20, widened the accepted set to all built-in tool names that its Claude Code publishes, `LSP` and `CronCreate` among them. The managed key involved is `builtinToolPolicy`.